Henrik, an IT lead, has decided that no Claude Code session at his company should let a classifier approve actions instead of a person. While trimming the sample settings file, he considers also deleting the key that stops developers' own skills and agents from loading, since developers complain about it.

The Claude Code HIPAA settings example README, in the anthropics/claude-code repository, advises against that pairing. An organization that sets `disableAutoMode` to `"disable"`, which removes auto mode, should keep `strictPluginOnlyCustomization` as well. The reason is subagent files: user and project subagent files can declare their own permission mode, and `strictPluginOnlyCustomization` stops them from loading. The cost, which the README lists among what developers lose, is that their own skills, commands, and agents don't load. Henrik keeps both settings in `managed-settings.json`.